**Briefing: what the Zoom plugin highlights in the Zoom Meeting SDK for iOS**

*Subject.* Among the partner-built Claude plugins in the anthropics/knowledge-work-plugins repository on GitHub is the Zoom plugin, which helps plan, build and debug Zoom integrations. It ships an iOS Reference Map that covers the Zoom Meeting SDK. This briefing summarizes what the map says about the shape of the iOS API and about the changes worth watching.

*Shape of the API.* By the map's account, four surface areas of the Zoom Meeting SDK for iOS are notable. The first is the set of category extensions on `MobileRTCMeetingService`, which is the only identifier that the map's list of surface areas names. The second is a delegate architecture that the map calls "protocol-heavy". Helpers for audio, video, share and raw data make up the third. The fourth groups the BO, webinar and AI companion interfaces.

*What may change.* The map uses the term "drift signals" for kinds of change in the SDK that a reader should watch, and it names two. One is new AI Companion and smart summary handlers. The other is category-level method movement between releases. Each signal touches a subject that also appears among the surface areas: AI companion interfaces in the first case and categories in the second.

*Where to look.* Two Zoom addresses are given in the map. The docs for iOS are at https://developers.zoom.us/docs/meeting-sdk/ios/. The API reference is at https://marketplacefront.zoom.us/sdk/meeting/ios/annotated.html.